**I have a meeting with the person who owns our Claude Enterprise budget to settle how we'll manage spend. What should I walk in with?**

Bring three items. First, the defaults you propose: the organization-wide default model, plus the default model and effort cap for any custom role that needs something different. Second, the review cadence and the person who will run the review; monthly is the recommended start, tightened to weekly or biweekly early in a rollout. Third, the rule you'll apply before approving any increase to a spend cap. An example is checking whether the extra spend is justified or a symptom, then adjusting settings if usage is the problem and re-basing the cap if it was set too low.